Some of the roles that a Claude Enterprise rollout calls for have never had to exist, and a company may have no one who has ever been a "Claude spend owner." Titles also differ widely from one company to the next. For both reasons, Claude Academy recommends looking at accountability and the ability to commit when choosing an owner for each of the five rollout decisions. The result can be one person covering several decisions or five separate owners, depending on the company's size and its rollout strategy.